Is cost or correctness the bigger concern for this agent? On the Claude API, the answer points to a value for one request parameter, which trades thoroughness against token efficiency:

```
output_config: {effort: ...}
```

If correctness ranks above cost, fill in `max`. If the goal is a balance, `medium` is frequently a favorable pick. Both are values of effort, subject to what the selected model supports.